**Only 20 RBAC group members come back**

*Question:* Our RBAC group has a few hundred people, but the Claude API members call returns 20. Is the list capped at that?

*Answer:* No, 20 is just the default page size. The beta List RBAC Group Members endpoint takes an optional `limit` query parameter that sets how many items each page contains. It defaults to 20 and accepts values from 1 to 1000. To ask for up to 500 members in one page:

```
GET /v1/organizations/rbac_groups/{rbac_group_id}/members?limit=500
```

A single page holds at most 1000 items, so a group larger than that needs more than one request, with the `next_page` token from one response passed as `page` in the next. The RBAC Groups API is available to Claude Enterprise organizations only.